# The `project_tag_key_id` path parameter

`project_tag_key_id` is the single path parameter of the Claude API's Get Project Tag Key endpoint. It is a string holding the ID of the tag key to retrieve, and such IDs begin with the prefix `tkey_`. It fills the last segment of the route:

```
GET /v1/organizations/apps/project_tag_keys/{project_tag_key_id}
```

The tag key it identifies is one the organization defined in claude.ai. This endpoint belongs to the Admin API for project tags, in beta for eligible Claude Enterprise organizations.